**How to manage an environment's lifecycle in Claude Managed Agents**

An environment is a Claude Managed Agents resource that sessions reference. Managed Agents is in beta, so raw HTTP requests carry `anthropic-beta: managed-agents-2026-04-01` in addition to `anthropic-version` and an API key. The SDK sets the beta header on `client.beta.environments.*` calls.

1. **Create it.** Send `POST /v1/environments` (CreateEnvironment). The Python and TypeScript method is `client.beta.environments.create`; Go uses `client.Beta.Environments.New`.
2. **Find it again.** `GET /v1/environments` (ListEnvironments) lists environments, and `GET /v1/environments/{environment_id}` (GetEnvironment) shows the details of one.
3. **Change it.** UpdateEnvironment uses the verb `POST`, sent to `/v1/environments/{environment_id}`.
4. **Monitor it, if it is self-hosted.** `GET /v1/environments/{environment_id}/work/stats` (WorkQueueStats) shows the work queue's depth, what is pending and the workers. A work item that has been claimed can be halted with `POST /v1/environments/{environment_id}/work/{work_id}/stop` (StopWork). Both calls authenticate with the `x-api-key` header.
5. **Retire it.** Two operations exist. `POST /v1/environments/{environment_id}/archive` (ArchiveEnvironment) turns the environment read-only. Sessions that already use it keep going, while new sessions can no longer reference it. Archiving is the terminal state, because no unarchive operation exists. `DELETE /v1/environments/{environment_id}` (DeleteEnvironment) deletes the environment and answers with HTTP 204.

Since an archived environment is read-only and cannot be restored, any planned update from step 3 has to be sent before the archive call in step 5.